Tomás, an open-source maintainer, added a contributor's plugin to his Claude Code catalog and meant to paste the repository in later. The entry looked like this:

```json
{
  "name": "release-notes",
  "source": { "source": "github" }
}
```

He was puzzled when the check rejected it, because `github` is a real, correctly spelled type.

Naming a known type isn't enough in a Claude Code `marketplace.json`, the file that defines a plugin marketplace and lists where each plugin is fetched from. When a required field is missing or has the wrong type, the `source` object matches no source type, and `claude plugin validate` reports the error `Invalid input`. A `github` source without `repo` is exactly this case. Tomás has to add the `repo` field to the `source` object, confirm that every required field has the right type, and validate again.